**Where do I look up child organization UUIDs for `axt-verify` when our Compliance Access Key belongs to the parent?**

Use the Claude Console, not the Compliance API responses under verification. There are two routes:

- Switch to the child organization in the account menu at the bottom of the Console sidebar, then open `platform.claude.com/settings/organization`.
- Check the parent organization's list of organizations in the Console.

You need every child's UUID because the Access Transparency transparency log (in beta) exists per organization. With a parent-organization key, run a separate copy of `axt-verify` for each child, and give each copy its own `--org` value and its own `--state` file.